**`unwrap` and `parse_unverified` in beta webhooks (PHP SDK)**

`unwrap`, in the beta webhooks support of the Anthropic PHP SDK, was changed in version 0.45.0 (2026-08-31) so that it verifies webhook signatures. The same version added `parse_unverified` to beta webhooks. Separately from the webhook work, 0.45.0 added support for organization compliance settings in the Admin API.